# Briefing: The `ZoomVideoSDKErrors` Enum by Numeric Range

`ZoomVideoSDKErrors` is the result type that many methods of the Zoom Video SDK for Windows return. The API reference in the partner-built Zoom plugin (anthropics/knowledge-work-plugins) arranges its values in numbered groups, so the leading digit of a four-digit code points to its group. All names below omit the shared prefix `ZoomVideoSDKErrors_`.

**General codes (0 to 10, and 100).** Success is 0. The failures run Wrong_Usage 1, Internal_Error 2, Uninitialize 3, Memory_Error 4, Load_Module_Error 5, UnLoad_Module_Error 6, Invalid_Parameter 7, Call_Too_Frequently 8, No_Impl 9 and Dont_Support_Feature 10. Unknown stands apart at 100.

**Authentication (1000+).** This group has five values: Auth_Error 1001, Auth_Empty_Key_or_Secret 1002, Auth_Wrong_Key_or_Secret 1003, Auth_DoesNot_Support_SDK 1004 and Auth_Disable_SDK 1005.

**Session (3000+).** Eleven codes belong here: Session_Join_Failed 3001, Session_No_Rights 3002, Session_Already_In_Progress 3003, Session_Dont_Support_SessionType 3004, Session_Reconnecting 3005, Session_Disconnecting 3006, Session_Not_Started 3007, Session_Need_Password 3008, Session_Password_Wrong 3009, Session_Remote_DB_Error 3010 and Session_Invalid_Param 3011.

**Audio and video.** Audio uses Session_Audio_Error 4001 and Session_Audio_No_Microphone 4002. Video uses Session_Video_Error 5001 and Session_Video_Device_Error 5002.

**Sharing.** The share group contains Session_Share_Error 6001, Session_Share_Module_Not_Ready 6002, Session_Share_You_Are_Not_Sharing 6003, Session_Share_Type_Is_Not_Support 6004 and Session_Share_Internal_Error 6005.

**Final entry.** Dont_Support_Multi_Stream_Video_User closes the enum at 7001.

Two pairs of names are easy to confuse. Invalid_Parameter is the general code 7, while Session_Invalid_Param is 3011. Internal_Error is 2, while Session_Share_Internal_Error is 6005.